A magazine editor has articles spread across several Asana projects. She wants to put one label on everything bound for the spring issue and then pull up the whole set at once.

Tags do this, and the asana-api skill in Anthropic's claude-tag-plugins repository lists the Asana REST API calls for them. She first creates the label with `POST /tags`, sending `name` and `workspace` in the body's `data`:

```json
{"data": {"name": "Spring issue", "workspace": "WORKSPACE_GID"}}
```

Next, each article's task gets the tag through `POST /tasks/{task_gid}/addTag`. The field `tag` takes the tag's gid, its string identifier, and not its name:

```json
{"data": {"tag": "TAG_GID"}}
```

When an article slips to summer, `POST /tasks/{task_gid}/removeTag` takes the same body and removes the label. To see the spring lineup, she calls `GET /tags/{tag_gid}/tasks`, which lists the tasks carrying that tag.